**Q: I work on an online store and I'm new to all this. Does the Botify plugin for Claude say anything about AI agents that shop?**

A: It does. The Claude marketplace listing for Botify MCP, the plugin that brings a user's GEO and SEO data from Botify into Claude, says that it helps users "get ready for shopping agents like Meta Muse, Grok Bot, ChatGPT Dots and Claude Duet." Those four names are given as examples, introduced by the word "like". The claim comes from the listing, which puts it in the same sentence as checking which pages AI bots reach through crawler, log file and Google Search Console data.